**Restricting the input, the output, or both**

There are three ways to keep a product built on Claude Platform from being open-ended, and each has a typical example. If you alone author the instructions and users simply receive a summary, you have restricted the input, as a meeting recap does. When shoppers phrase requests freely but only your listings come back, the output is restricted, which describes a shopping assistant. A purchase that returns nothing beyond "approved" or "declined" restricts both sides, the pattern of a fraud check. Provided the product enforces the restriction, all three are classified as non-promptable offerings.